viaNexus vAST is a listing in the Claude marketplace that brings viaNexus into AI workflows. viaNexus is a financial data marketplace, and according to its listing it delivers prices, news, fundamentals and global macroeconomic data directly from its provider partners, which it calls trusted. The letters vAST are short for viaNexus Agentic Service Technology.